A tech lead named Tomasz wants his team to agree on an approach before any code exists. His workaround is a team rule, "discuss the design first", which people forget under deadline pressure, so the design debate ends up happening over a finished diff.

Plan mode in Claude Code enforces that order itself. While a session is in plan mode, Claude can read the codebase but cannot edit files until the engineer accepts the plan. Claude Academy's AI-native SDLC playbook points to this as the reason design review happens before any code is generated. At that point, changing course is still a matter of editing a document. Tomasz has his engineers start sessions in plan mode, correct the written plan while it is only text, and accept it once the approach is right. Claude starts implementing after that acceptance.